Priya must roll Claude Desktop on 3P out to a mixed fleet of Macs and Windows PCs at an engineering firm, all calling Anthropic's Claude API. She had started writing the configuration profile by hand.

The app's in-app configuration window can generate it for her:

1. On an evaluation device, she opens **Developer > Configure Third-Party Inference…**.
2. Under **Connection**, she sets **Inference provider** to **Claude API**.
3. She sets **Credential kind** to match her authentication approach: **Interactive sign-in**, **Static API key** or **Helper script**.
4. She clicks **Export**, which yields a `.mobileconfig` file for macOS or a `.reg` file for Windows, and deploys it with MDM.

With this provider, inference traffic goes to Anthropic's API endpoints instead of remaining within a cloud provider.